**Self-test: true or false on Claude Code Analytics API records**

Decide on each statement before reading its answer. All refer to `/v1/organizations/usage_report/claude_code`, the Admin API endpoint that reports daily Claude Code usage on the Claude API.

**1. An `estimated_cost.amount` of 2450 means $2,450.**
False. The amount is an estimate in US cents for one model, so 2450 is $24.50.

**2. A reporting job needs a branch for each value of `estimated_cost.currency`.**
False. The field is always `USD`.

**3. A record with `customer_type` set to `subscription` shows that the API includes everyone's Pro or Max plan usage.**
False. The field is either `api` or `subscription`, and in both cases records cover only usage authenticated against your Claude Console organization. Usage from signing in to Claude Code with a Claude subscription plan is attributed to the person's claude.ai organization and isn't returned.

**4. `subscription_type` can be empty.**
True. It is `null` when there is no subscription type, and otherwise `enterprise` or `team`.

**5. Every `actor` object has an `email_address`.**
False. The actor is the user or API key that performed the actions. Type `user_actor` has `email_address`, while type `api_actor` has `api_key_name`.

**6. `starting_at=2025-09-08` returns everything from that date onward.**
False, despite the parameter's name. It is required, takes a UTC date in YYYY-MM-DD format, and returns metrics for that single day.

**7. Three records for one email address with costs of 113, 40 and 47 give a daily estimate of $2.00.**
True. Each record holds one combination of dimension values, and an actor's records add up to the daily total: 200 cents.